Command with Bash Execution is the pattern that the command-development skill, in Anthropic's plugin-dev toolkit, gives for putting shell output into a Claude Code slash command. Its frontmatter sets `allowed-tools: Bash(git:*)`, and its body uses an exclamation mark followed by a backticked command, which executes that command and includes the output.

```markdown
---
description: Show Git status
allowed-tools: Bash(git:*)
---

Current status: !`git status`
Recent commits: !`git log --oneline -5`
```

Both embedded commands in this example are git commands.